A deployment run object, as returned in the `data` array of the Claude API's beta List Deployment Runs endpoint (`GET /v1/deployment_runs`), records one firing of a Managed Agents deployment. It has eight fields: `id` (a `drun_...` identifier), `agent`, `created_at`, `deployment_id`, `error`, `session_id`, `trigger_context` and `type`. The value of `type` is `"deployment_run"`. `created_at` is the time the record was persisted, and `deployment_id` names the deployment that produced the run.